Subscribers who want to use the Claude API in addition to the Claude chat experience get something toward it if they are on the Max, Ultra or Team plan. Each of those three plans includes credits for the Claude API on a monthly basis. The benefit is known as monthly API credits.